**Decision guide: choosing among the skills of the OpenAlex plugin for Claude**

The OpenAlex plugin for Claude includes three skills, named check-references, literature-search and research-landscape. Each works with OpenAlex, an index of scholarly research, and each suits a different kind of request. What the user brings and what the user wants back point to the fitting skill.

**The user already has citations and wants them verified.** This is the job of check-references. It takes a reference list or a set of citations and checks them against OpenAlex. Three kinds of problem get flagged: references that don't exist, references that don't match, and references that were retracted. A pasted bibliography or pasted citations are typical occasions for it.

**The user has a topic and wants things to read.** Here literature-search applies. It finds scholarly papers on the topic with OpenAlex, and its report includes the exact query that produced them. Requests for papers, studies, evidence or prior work fall under this skill, and so does a request for a reading list.

**The user has a topic and wants to know who works on it.** That request belongs to research-landscape. Its map covers five kinds of leading contributor or venue: authors, institutions, countries, journals and funders. It also covers how output has grown. A question about who publishes most on something is one of the cases it is meant for.

Both literature-search and research-landscape start from a topic, with the first returning papers and the second returning a picture of the field. The check-references skill starts from references that the user supplies.